A background session that only commented on a pull request with `gh` was not connected to it in Claude Code before v2.1.205, when creating or checking out were the triggers. That release added editing, commenting, closing, and marking ready. It also covered two cases that had been missed: a push from a local branch whose name doesn't match, and a creation command whose output ran past the inline limit. Each now produced a pull request link for the session in agent view, a research-preview feature.